Structured outputs, a specified output shape and the removal of commentary between tool calls all cut output tokens on the Claude API, which shortens the wait for long visible output. Each makes Claude write less. Two risks come with them. A prescribed shape can cut content that the task needs. Inside an agent, shorter replies change what happens next, so the effect reaches beyond the reply that was shortened.